**Incident review: three missing weekly digests (Claude Managed Agents, beta)**

*Setup.* A scheduled deployment, meaning a cron schedule that creates an agent session each time it fires, produced a Monday digest. Readers noticed that three digests never arrived.

*Investigation.* Every trigger attempt, whether it comes from the schedule or from a manual call, leaves a `deployment_run` record with a `drun_` ID. A record holds the new session's `session_id` or an `error.type`. The on-call engineer filtered for failures:

```
GET /v1/deployment_runs?deployment_id=...&has_error=true
```

ListDeploymentRuns is paginated, and she read through to the end. One failed record turned up, with `error.type` equal to `vault_not_found_error`. Other values the field can take include `environment_archived_error`, `agent_archived_error` and `session_rate_limited_error`.

*The other two weeks.* A colleague had noticed that failure and called `POST /v1/deployments/{deployment_id}/pause` while he sorted it out. Two Mondays passed during the pause. He then called `POST /v1/deployments/{deployment_id}/unpause` and assumed that the skipped digests would be generated. UnpauseDeployment does not backfill. It resumes at the next occurrence of the schedule.

*What went right.* Pause was the correct way to stop the schedule, since it is reversible. `POST /v1/deployments/{deployment_id}/archive` would have halted it too, but archiving is terminal and makes the deployment immutable, so that deployment's schedule could not have resumed.

*Actions.*
1. Poll for `has_error=true` runs after each Monday firing.
2. When pausing, note which occurrences fall inside the pause and decide which ones need replacing by hand.